Browsing her AWS CloudTrail log, cloud administrator Amara sees a temporary role session she does not recognize. She has been guessing at its origin by comparing timestamps with her teammates' calendars.

If a Claude Code session caused it, the Compliance API offers a direct match. Its `ccr_agent_proxy_anthropic_oidc_token_exchanged` activities record the Claude Code agent proxy exchanging an identity token for short-lived cloud credentials. For the "aws" target, `role_arn` is the IAM role the token was exchanged for, such as "arn:aws:iam::123456789012:role/example-role". The `role_session_name` field matches the session name recorded in the organization's own CloudTrail log.

Amara filters the events returned by `GET /v1/compliance/activities` in Python:

```python
matches = [e for e in events
           if e["target"] == "aws"
           and e["role_session_name"] == cloudtrail_session_name]
```

Both fields are empty for other targets, so this match works for AWS only.